Exit code 1 together with the words "is not yet available in this build" means that Claude Code found its import flow turned off. The deciding value is a feature flag, which Claude Code gets from Anthropic and stores in a cache on disk; this message appears when the cached value is off. The full text suggests running `claude` and using `/mcp`, or editing `~/.claude/settings.json` directly. The command gated this way is `claude import`.